If part of your application waits to be called when something happens in a session, that design has to change on your own Claude Managed Agents server. Read the session's event stream to follow its progress, and have workers poll for work. The hosted feature being replaced is webhook notifications, which a self-hosted Claude Managed Agents server doesn't offer and never sends.